**Q: Our finance lead is curious about this one. I believe the Kolena connector has tools for billing and usage too, not only for document work. True?**

That's correct. The Kolena connector for Claude, whose main purpose is turning repeated document review into Kolena Agents, also includes four account and usage tools:

- `kolena_list_accounts`
- `kolena_list_workspaces`
- `kolena_get_billing_summary`
- `kolena_list_usage_records`

For a finance lead, the two relevant names are `kolena_get_billing_summary` for billing and `kolena_list_usage_records` for usage. The other two are named for listing accounts and workspaces. All four are "get" or "list" tools, and they make up four of the 20 tools that the connector's page in the Claude marketplace names.